`/add-dir` is a built-in Claude Code command that grants Claude file access to an additional directory. The grant is for the current session, which is the single run of `claude` from launch to exit. Use it when the files Claude needs are in a directory that it does not yet have access to.